**I'd like to kick off Claude Code in my terminal, step away from my desk, and keep steering that same session from the Claude app. Is that possible?**

That's what Remote Control is for. Launch Claude Code with `--remote-control`, or the shorter `--rc`, and you get an interactive session with Remote Control enabled. You can then also control it from claude.ai or from the Claude app.

Naming the session is optional. To set a name, pass it right after the flag:

```bash
claude --rc
claude --remote-control "My Project"
```